Code copied from creating a vault credential needs an edit before it can rotate one. In the Go SDK for Claude Managed Agents, where vaults keep MCP server credentials, creation writes `AccessToken: "xoxp-..."` and `RefreshToken: "xoxe-1-..."` as bare strings. Rotation with `client.Beta.Vaults.Credentials.Update` wraps each token, and the expiry is given with `anthropic.Time` (`newExpiry` is a `time.Time`):

```go
OfMCPOAuth: &anthropic.BetaManagedAgentsMCPOAuthUpdateParams{
    AccessToken: anthropic.String("xoxp-new-..."),
    ExpiresAt:   anthropic.Time(newExpiry),
    Refresh: anthropic.BetaManagedAgentsMCPOAuthRefreshUpdateParams{
        RefreshToken: anthropic.String("xoxe-1-new-..."),
    },
},
```

The struct that expects the wrapped form is `anthropic.BetaManagedAgentsMCPOAuthUpdateParams`.